**`/rename`, `--resume`, and `--continue` in Claude Code**

`/rename` gives the current Claude Code session a name, which helps with work that spans several days. Run it inside the session:

```text
/rename oauth-migration
```

Later, from your shell, pass that name to `--resume` to pick the session back up:

```bash
claude --resume oauth-migration
```

`claude --continue` needs no name, because it resumes whichever session was the most recent.